# Creating versus editing: two paths through the docx skill

The docx skill lives at `resume-generator/.claude/skills/docx/SKILL.md` in anthropics/claude-agent-sdk-demos, Anthropic's GitHub repository that holds the resume-generator demo. It describes itself as handling document creation, editing and analysis for .docx files, with tracked changes, comments, formatting preservation and text extraction supported. The license line reads "Proprietary. LICENSE.txt has complete terms". Creation and editing use different languages, tools and reference files.

| | New document | Existing document |
|---|---|---|
| Tool | docx-js | Document library |
| Language | JavaScript or TypeScript | Python |
| Mandatory reading | `docx-js.md`, about 500 lines | `ooxml.md`, about 600 lines |
| What the reading covers | Syntax, critical formatting rules, best practices | Document library API, XML patterns |
| Final step | `Packer.toBuffer()` | `pack.py` |

What the paths share is their first step. In both, Claude is instructed to read the reference file completely before starting, and the skill says never to set any range limits when doing so.

After that they diverge. Building from scratch with docx-js involves writing one JavaScript or TypeScript file that uses the Document, Paragraph and TextRun components, then exporting it as .docx through `Packer.toBuffer()`.

Editing adds a step on each side of the code. Once `ooxml.md` has been read, the file is unpacked into a directory, a Python script using the Document library is created and run, and the directory is packed back into a Word file:

```bash
python ooxml/scripts/unpack.py <office_file> <output_directory>
# create and run the Python script that uses the Document library
python ooxml/scripts/pack.py <input_directory> <office_file>
```